**How an asset-comps run stays resumable**

To pick up a competitor analysis where it left off, Claude needs a saved record of the work so far. The asset-comps skill from the anthropics/life-sciences repository on GitHub handles this by having Claude save its state to files whenever a phase ends and load those files again when the skill starts. These state files are called waypoints, and their location is `<workdir>/waypoints/`.